**Q: My Claude Code hook blocks any shell command that begins with `git push`. It's worked for ages. Will it keep working under Code Mode?**

It can miss pushes. In Code Mode, the experimental feature where Claude's JavaScript makes the tool calls, a `git push` in a folder named `app` can reach your `PreToolUse` hook in this form:

```bash
cd 'app' && git push
```

A hook that looks only at the beginning of that string sees `cd`, not `git push`. Any `PreToolUse` hook that allows or blocks shell commands should check each part of the command, the way Claude Code's Bash permission rules do. Update yours to examine the part after `&&` as well as the part before it.